A QA analyst, Mei, has to draft a checklist of every way a request's headers could cause her company's Model Context Protocol (MCP) server to turn it away. Her list so far has a single item: wrong value.

SEP-2243, created 2026-02-04 to standardize HTTP headers on MCP's Streamable HTTP transport, names four validation failure conditions:

1. A required standard header, such as `Mcp-Method` or `Mcp-Name`, is missing.
2. A header value does not match the value in the request body.
3. A Base64-encoded value cannot be decoded.
4. A header value contains invalid characters.

Mei writes one test per condition. In each, she expects the server to answer with HTTP `400 Bad Request` and JSON-RPC error code `-32001` (`HeaderMismatch`). She notes in the test plan that SEP-2243 is Final and historical, and that the current MCP specification is the authority for requirements.